**Claude for M365 on an organization's own inference provider**

Claude for M365 is the set of Office add-ins that bring Claude into Excel, PowerPoint, Word, and Outlook. An organization that uses Amazon Bedrock, Google Cloud Vertex AI, Microsoft Foundry, or an LLM gateway can deploy these add-ins without requiring an individual Claude account for each person. Microsoft Foundry is the service formerly named Azure AI Foundry. In such a deployment the add-in connects through the organization's infrastructure, sends each prompt to the provider the organization has chosen, and receives Claude's response from that provider.

The route the add-in takes is called a connection path, and there are four: LLM gateway, Bedrock direct, Vertex AI direct, and Foundry direct. An IT admin picks one during deployment, and end users see the same interface whichever path is in place.

Vertex AI direct shows what a path involves. The add-in authenticates through Google OAuth and then calls Vertex AI directly. The organization supplies a Google Cloud project that has the Vertex AI API enabled and Claude model access, along with a Google OAuth client configured with the add-in's redirect URI.

In all configurations, prompts and responses travel only to the chosen inference provider. Domains that point to Anthropic, such as `pivot.claude.ai`, serve the add-in's interface, feature configuration, and operational telemetry rather than prompt or response content. Two features are exceptions that send content through `pivot.claude.ai`: dictation and icon search in PowerPoint. Both are available only when users sign in with a Claude account and inference goes to `api.anthropic.com`.